A product owner on a payroll software team must lead the meeting where the team decides what to take on for its next cycle of work, and she needs an agenda. The stakeholder-update skill in Anthropic's product-management plugin calls this sprint or iteration planning. Its purpose is to commit to work for the next sprint and to align on priorities and scope.

The format has five steps, in order:

1. Review covers what shipped last sprint, what carried over and what was cut.
2. Priorities identifies the most important things to accomplish this sprint.
3. Capacity establishes how much the team can take on, accounting for PTO, on-call and meetings.
4. Commitment selects items from the backlog that fit capacity and priorities.
5. Dependencies flags any cross-team or external dependencies.